**Egress policy contents for a browser toolset container**

An egress policy restricts outbound traffic from the container where Claude's browser runs. For the browser toolset, in beta in Anthropic's Python and TypeScript SDKs, it should do three things:

- Block link-local and private address ranges in both IPv4 and IPv6, which includes the cloud metadata address `169.254.169.254`.
- Allow outbound connections only to the hosts the task needs.
- Allow DNS only to the container's resolver.

Rules that match IP addresses need one more step: resolve the allowed hostnames when the container starts.